**Q: We're running several agents and want each to learn from feedback the way Warp's do. Should we write one shared improver or a separate one for every agent?**

The Warp team's advice is to meet in the middle. An improver loop is the scheduled process that reads human feedback and proposes edits to an agent's base skill. Warp suggests a templated base loop that captures the overlap across your agents, with domain-specific weights layered on top. Scale affects the choice: a handful of improvers can each own one loop, but a hundred should share. Warp founder Zach Lloyd has noted that, outside the domain-specific knowledge, the improver skill for a code review agent is not that different from the improver for any other agent.